A frontend developer's team hosts all its sites on Cloudflare, and she asks whether a finance chat demo can live there as well. For the CopilotKit finance assistant quickstart (anthropics/claude-quickstarts), the frontend can, but Cloudflare Workers does not run the quickstart's Express server. A split deployment solves this, with the frontend on Vercel, Netlify or Cloudflare Pages and the server on any Node host.

1. Build the frontend with `VITE_COPILOT_RUNTIME_URL` pointing at the server's `/api/copilotkit`, then deploy `web/dist` as a static site. This build-time variable gives the runtime URL when the frontend is hosted separately, and it defaults to `/api/copilotkit`.
2. Run the server with `ALLOWED_ORIGINS`, its comma-separated list of CORS origins, set to the frontend's origin.

In her case, that means Cloudflare Pages plus a Node platform.